An employee-onboarding bot answers questions about laptops, badges and first-week schedules, using Claude on Google Cloud's Agent Platform. Its developer would like encrypted copies of the chats stored in the company's Google Cloud project and sees no obstacle, since nobody discusses health with this bot. Then a colleague mentions that the company once signed a health-data agreement directly with Anthropic.

That detail decides the question. The storage feature is Enterprise Frontier Safeguards (EFS), in beta, and the agreement is a Business Associate Agreement (BAA). When a company has a BAA with Anthropic, EFS is not currently available for its organization on Google Cloud's Agent Platform. The restriction is stated for the organization, so the bot's subject matter doesn't lift it. It is distinct from the rule that traffic containing protected health information (PHI) must never use EFS, even with a cloud-provider BAA.